If `cargo add anthropic` leaves a Rust project with a 0.0.x version, the project has a community crate and not the official Claude API SDK, so the interface won't match. This happens when the Rust toolchain or the project's `rust-version` is too old. The fix is to remove the crate, update, and reinstall:

```bash
cargo remove anthropic
# update the toolchain or rust-version
cargo add anthropic
```

The official SDK, currently in beta, begins at version 0.1.0.